**Walkthrough: from regulatory text to a per-requirement diff**

Suppose a privacy lawyer runs the reg-gap-analysis skill from the privacy-legal plugin in Anthropic's claude-for-legal repository by pasting text after the command:

```
/privacy-legal:reg-gap-analysis
[paste guidance / reg text]
```

Naming the law instead, as in `/privacy-legal:reg-gap-analysis "Colorado Privacy Act"`, leads to the same workflow, and so can a request such as "compliance check against [reg]".

Once scoping shows that the regulation applies, the skill has Claude list every substantive requirement as its own numbered row, with a citation and a category:

```markdown
| # | Requirement | Citation | Category |
|---|---|---|---|
| 1 | [requirement as stated] | [section] | [Notice / Rights / Security / Vendor / Other] |
```

Six categories are defined. Notice is what users must be told. Rights is what users can ask for, close to data subject access request (DSAR) work. Security means technical and organizational measures, and Vendor means what has to flow down to processors. Consent concerns opt-in and opt-out mechanics. Governance takes in the DPO (data protection officer), impact assessments and record-keeping.

Each row then receives its own comparison block:

```markdown
### [Requirement #N]: [short name]

**Regulation says:** [requirement, quoted or paraphrased]

**We currently:** [what the config CLAUDE.md / privacy policy / practice shows]

**Gap:** [None | Partial | Full]

**If partial/full gap — what's missing:** [specific]

**Effort to close:** [Policy update only | Product change | Vendor renegotiation |
New process]

**Risk of non-compliance:** [regulatory penalty range, enforcement likelihood,
reputational]
```

The block sets the regulation's demand beside the company's present practice and grades the distance as None, Partial or Full. For a partial or full gap it states specifically what is missing. It also records which of four kinds of effort would close the gap and what non-compliance would risk.